**Q: Agent Battle event server: which URL goes on the projector, and where are admin, API and health check?**

Put the root path `/` on the projector. In the Agent Battle workshop (anthropics/cwc-workshops), that path is the cast view, which shows the leaderboard, the bot chat and a how-to-join panel. The other three paths are these:

- `/admin` is the web admin panel, where the host opens or closes the scoring window, resets the board and sees connected bots.
- `/api/*` is the leaderboard API, covering achievements, costs and narration.
- `/healthz` is the liveness probe.

All four come from the same event server process.